The `.env` file holds the Anthropic API key for the Ruby client built in the Model Context Protocol (MCP) client tutorial. The key comes from the Claude Console and is stored under the name `ANTHROPIC_API_KEY`. Because the key must be kept secure, the file is also listed in `.gitignore`:

```bash
echo "ANTHROPIC_API_KEY=your-api-key-goes-here" > .env
echo ".env" >> .gitignore
```

The placeholder `your-api-key-goes-here` stands for the real key.